A Go program that needs to see or modify a Claude Tag bundle's repositories talks to `/v1/organizations/claude_tag/bundles/{bundle_id}/repositories`, using GET to fetch and POST to update, and receives `*anthropic.BetaClaudeTagBundleRepositories` from either request. With the Anthropic Go SDK, the fetch takes `anthropic.BetaOrganizationClaudeTagBundleRepositoryGetParams` and the update takes `anthropic.BetaOrganizationClaudeTagBundleRepositoryUpdateParams`, following the context and the bundle ID. The beta methods are `Get` and `Update` on `Bundles.Repositories`, which lists no others.

```go
repos, err := client.Beta.Organization.ClaudeTag.Bundles.Repositories.Get(ctx, bundleID, query)
repos, err = client.Beta.Organization.ClaudeTag.Bundles.Repositories.Update(ctx, bundleID, params)
```